**EFS is live for our customers. Is the staff side done too?**

*Product team finished the customer rollout months ago. I administer only the organization our employees use. Is there anything left, or do I just switch it on?*

One step comes first, and it needs someone else. Customers having Enterprise Frontier Safeguards (EFS, in beta) doesn't link your internal organization, the separate one for staff use of Claude. Linking takes a person who is an admin of the organization that carries customers' traffic and of every organization being linked to it, so ask a colleague who administers both. The link is permanent.

With the link in place, your own role is enough: an admin of only the internal organization can set up EFS in the Claude Console.